**Design note: an agent service on the first-party Claude API**

*Context.* A team is building a new service on Claude Managed Agents, which runs agent sessions in managed cloud sandboxes through the beta Agents, Sessions, and Environments APIs. It has no existing cloud commitment.

*Platform.* Managed Agents can be used in four places: the first-party Claude API, Amazon Bedrock, Claude Platform on AWS, and Claude Models on Google Cloud (Anthropic managed). The team chooses the first-party API. It is the recommended fit for new integrations and full feature access, it delivers the latest models and features directly, and billing and support come from Anthropic.

*Payload sizes.* On this API, requests to Sessions, Agents, and Environments may be at most 32 MB. The other ceilings are higher: 128 MB for Messages and Token Counting, 256 MB for Message Batches, and 500 MB for the Files API. The service checks size before sending, since going over produces a 413 `request_too_large` error.

*Logging.* Three response headers are stored with every call:

- `request-id` uniquely identifies the request and goes into support tickets.
- `anthropic-organization-id` names the organization that owns the credential used.
- `anthropic-workspace-id` names the workspace that the credential resolved to, for example `wrkspc_01AbCdEfGhJkLmNpQrStUvWx`.

The workspace header appears even for the organization's default workspace, so the log schema does not need a special case for that workspace. Recording both IDs lets the team see from the logs which organization and workspace served a given call.